**I have a Claude Code rule that should cover a few different file patterns. Can `paths:` take more than one glob as a proper list?**

Claude Code 2.1.84, released March 26, 2026, made the `paths:` frontmatter accept a YAML list of globs. The change applied to both rules and skills. Frontmatter is the YAML block at the top of the file, and a glob is a wildcard file pattern. A list of two globs looks like this:

```yaml
---
paths:
  - "src/**/*.ts"
  - "tests/**/*.ts"
---
```

Each list item holds one glob. The list form arrived in 2.1.84, so confirm with `claude --version` that everyone sharing the rule or skill has that release or later.